Daniel administers developer tools at an architecture firm. Two things concern him: the coding assistant requesting web addresses, and the assistant uploading work to claude.ai. Claude Code treats these as two separate paths that can carry session content off a machine, each with its own pair of managed settings keys.

For the WebFetch tool, the controls are `permissions.deny` and `allowManagedPermissionRulesOnly`. For tools that upload to claude.ai, Artifact being one example, the controls are `permissions.deny` and `enableArtifact`. So `permissions.deny` applies to both, and the second key differs.

Auditing is the same for each path. Daniel collects the `tool_decision` and `tool_result` OpenTelemetry events from Claude Code: the first records whether a call was allowed or denied, and the second covers calls that executed.